Implementation Quality is one group of the Quality Checklist in the Python MCP guide of Anthropic's mcp-builder skill (anthropics/skills repository). Its first item reads "FOCUSED IMPLEMENTATION: Most important and valuable tools implemented". The group also checks that all tools have descriptive names and documentation, and that the server name follows the format `{service}_mcp`, in lowercase with underscores. A server created with FastMCP, the high-level framework in the official MCP Python SDK, receives that name at initialization:

```python
from mcp.server.fastmcp import FastMCP

mcp = FastMCP("github_mcp")
```